**Streaming in the Claude Agent SDK**

Streaming is the Claude Agent SDK feature for displaying an agent's activity live. When it is enabled, an application can show text and tool calls as the agent loop runs. That loop is the cycle in which Claude evaluates a prompt, calls tools, receives the results, and repeats until the task is complete. Streaming is the recommended feature to turn on when building an interactive UI on top of the SDK.